**Migrating a Java build from Gradle to Maven. How do the dependencies for Anthropic's MCP helpers carry over?**

Both builds need the same two artifacts: the base `anthropic-java` SDK and `anthropic-java-mcp`, which holds the client-side helpers that convert Model Context Protocol (MCP) types to Claude API types. The helper artifact requires Java 17 or later. In Gradle the pair looks like this:

```kotlin
implementation("com.anthropic:anthropic-java:3.27.0")
implementation("com.anthropic:anthropic-java-mcp:3.27.0")
```

In Maven, declare two dependencies under `groupId` `com.anthropic`, each at version `3.27.0`:

```xml
<dependency>
    <groupId>com.anthropic</groupId>
    <artifactId>anthropic-java</artifactId>
    <version>3.27.0</version>
</dependency>
<dependency>
    <groupId>com.anthropic</groupId>
    <artifactId>anthropic-java-mcp</artifactId>
    <version>3.27.0</version>
</dependency>
```